**Splitting long text into 2,000-character slices**

Before Claude can summarize a long document piece by piece, the text must be divided. A single Python list comprehension does it by position, taking `chunk_size` characters at a time from the start of the string to its end:

```python
[text[i : i + chunk_size] for i in range(0, len(text), chunk_size)]
```

With `chunk_size` at its default of 2000, the slices are measured in characters and cut at fixed offsets. The Claude Cookbook summarization guide begins `summarize_long_document(text, max_tokens=8192)` with this split, by calling the function that wraps it: `chunk_text(text, chunk_size=2000)`.